# Worked example: turning a Claude Tag block into an allow

Suppose a Claude Tag Bundle holds a Bundle Domain, a record that allows or blocks requests, and this one currently blocks a host. An administrator wants to let the requests through using the beta Claude API.

She begins by reading the record with Get Bundle Domain, which returns one Bundle Domain:

```
GET /v1/organizations/claude_tag/bundles/{bundle_id}/domains/{domain_id}
```

To understand its reach, she recalls how `BetaClaudeTagBundleDomainMatch` works: the Bundle Domain covers the requests that fit every field of the match.

The change goes through Update Bundle Domain, a `POST` to the same path:

```
POST /v1/organizations/claude_tag/bundles/{bundle_id}/domains/{domain_id}
```

Updates are partial. Any field she omits stays as it was, and this holds inside `match` too. `BetaClaudeTagBundleDomainMatchUpdate` specifies the requests to cover and leaves an omitted field unchanged. A related object, `BetaClaudeTagBundleDomainMatchParam`, also specifies the requests to cover.

Her edit triggers one extra requirement. Because she is changing `action`, the request must also send `ports`, `methods` and `path_patterns`. The API's HTTP method type, `BetaClaudeTagBundleDomainMethod`, accepts `"GET"`, `"HEAD"`, `"POST"`, `"PUT"`, `"PATCH"`, `"DELETE"` or `"OPTIONS"`, seven values in all.

After the update, the Bundle Domain keeps its identifier, so the same `domain_id` still retrieves it.